**Where an MCP server publishes its webhook signing keys**

An MCP server that signs Events webhook deliveries with ed25519 lists the public keys in its Server Card at `extensionsInfo["io.modelcontextprotocol/events"].webhooks`. The MCP Inspector web client uses them only from a trusted card, one served over HTTPS from the remote URL's own origin without a cross-origin redirect. With **Use the Inspector's receiver** selected, the Events subscribe form shows each key's `kid` and any egress IP ranges, or gives the reason they go unused. The signature these keys check is the `v1a,` signature.